A new version of a custom Agent Skill in the Claude Skills API is a complete snapshot of the Skill, not a delta against the previous version. A custom Skill is an uploaded folder holding a `SKILL.md` file plus any supporting scripts or resources. Each time you create a version, you upload that full file set. Any file left out of the upload isn't carried over from the earlier version.